**Q: My understanding is that Claude's voice mode works in turns, where I speak and then it answers. Is that accurate?**

That is accurate. As Anthropic described it in its July 23, 2026 update, voice mode in the Claude apps takes turns: Claude listens, pauses to think, and then responds. Anthropic also said that with the more capable models added in that update, Claude Opus and Claude Sonnet, you can talk through a half-formed idea and work out what you actually think. In Anthropic's description, Claude asks follow-up questions and builds on your thinking rather than handing you an answer.